**Pinning exactly one token issuer**

A security reviewer, Olu, reads a colleague's C# server and asks: if the downloaded metadata named a different issuer than the one we expect, would its tokens get in? The colleague had set `ValidIssuer` and assumed that settled it.

It doesn't. In ASP.NET Core's `TokenValidationParameters`, `ValidIssuer` by itself also lets through the issuer that the authorization server's metadata names. The issuer is the identifier of the service that created the token. A Model Context Protocol (MCP) server built with the C# SDK closes the gap by using `IssuerValidatorUsingConfiguration` inside `AddJwtBearer` instead:

```csharp
var issuer = "https://auth.example.com";

options.TokenValidationParameters = new TokenValidationParameters
{
    IssuerValidatorUsingConfiguration = (tokenIssuer, _, _, configuration) =>
        tokenIssuer == issuer && configuration?.Issuer == issuer
            ? tokenIssuer
            : throw new SecurityTokenInvalidIssuerException("Unexpected issuer"),
};
```

Both the token's issuer and the metadata's issuer must now equal the configured value, and a mismatch in either one throws.